Students who finish a math worksheet early meet one identical task whichever tier they are in, and the teacher's plan shows that same text by drawing on `from_shared: anchor_activity`. Only one line is added for the teacher alone, and it says when to use the task and why it calls for mathematical reasoning. This is how the Anchor Activity section is built in the teacher plan described by the math reference of the `k12-lesson-differentiation` skill, in the GitHub repository anthropics/k12-teacher-skills.